**Deciding which scripts to leave alone**

Hamid, a freelance developer, is converting a client's Claude Code plugin from scripted checks to written instructions. Three scripts remain: one compares a number, one calls a scanner, and one finishes almost instantly. He asks whether these should be converted as well.

The plugin-dev toolkit's hook migration guide says command hooks, which run a script, still have their place alongside prompt hooks, which rely on an LLM. It gives three cases for keeping them:

- **Deterministic performance checks:** validation is purely mathematical or deterministic, such as a file size limit.
- **External tool integration:** the hook works with external tools that provide yes/no answers, such as a security scanner.
- **Very fast checks (< 50ms):** performance is critical and the logic is simple.

Each of Hamid's remaining scripts fits one of these cases, so by the guide's advice they can stay as command hooks.